Dispatchers at a pet-sitting marketplace get a Claude-written summary of each booking request, but whenever the network stalls, the admin page hangs far longer than anyone will wait. The developer nearly wrapped the call in a thread with a hand-rolled watchdog.

The Anthropic Ruby SDK already has a `timeout` option, measured in seconds. Without it, a non-streaming request waits 10 minutes before timing out. Setting it on the client changes the default for every request, and setting it inside `request_options` applies to a single call:

```ruby
anthropic = Anthropic::Client.new(timeout: 20)

anthropic.messages.create(
  max_tokens: 1024,
  messages: [{role: "user", content: "Summarize this booking request."}],
  model: :"claude-opus-5-6",
  request_options: {timeout: 5}
)
```

Here the client-wide limit is 20 seconds, and the summary call gets 5. Timed-out requests are retried by default, so the total wait can exceed a single timeout.